Remote virtual machines (VMs) are where Anthropic moved its developers' coding, alongside hard identity boundaries, to contain the blast radius at the coding stage. Deputy CISO Jason Clinton wrote on July 21, 2026 that the shift was relatively painless and gave more control and visibility than laptops alone. Agent traffic on the VMs is egress-allowlisted. This matters especially when an agent reads untrusted input that can carry a prompt-injection payload: an injected instruction can't reach arbitrary destinations on the internet, and exfiltration paths are limited to a small set of monitored services.